Amazon Bedrock does not accept the token that an organization's OpenID Connect identity provider issues, so Claude Desktop on 3P cannot authenticate to Bedrock directly with it. An administrator who wants users to sign in through the identity provider and still run inference on Bedrock places a token-checking proxy in between, one that validates the audience (`aud`) so that other tokens from the tenant are not accepted. The configuration then has the provider in `inferenceIdpOidc` (version 2.7032.0 and later, with `inferenceCredentialKind` set to `external-idp`), the models in `inferenceModels`, and the proxy's address in `inferenceBedrockBaseUrl`.